**Reference card: why saving an advised agent returns a 400**

In Claude Managed Agents (beta), an agent gains an advisor (a model that its primary thread consults mid-turn) through the `advisor` member of its `multiagent` block. The agent-advisor pairing is validated when the agent is saved, so a bad pair shows up as a 400 at save time. The cases below also include a naming conflict.

| Cause of the 400 | Rule behind it | Correction |
|---|---|---|
| The advisor model is too weak in absolute terms | An advisor has to meet a minimum capability bar | Choose a more capable advisor model |
| The agent's model outranks the advisor | The agent may not be more capable than its advisor, though equals can pair | Raise the advisor to the agent's level or above |
| The agent runs on Claude Fable 5.2 or Claude Mythos 5.2 with some other advisor | These agents accept only `claude-fable-5-2` or `claude-mythos-5-2` | Set the advisor's `model` to one of the two IDs |
| A listed agent is named `anthropic.advisor` | An enabled advisor reserves that name | Rename the listed agent |

The name in the last row is taken because the platform uses it itself. Each consultation runs in a spawned thread called `anthropic.advisor`, and the thread terminates on its own when the work is done.

To check a specific pair, use the executor-advisor pairing table of the Messages API advisor tool, reading the agent's own model as the executor. Managed Agents mirrors that table. The third row matters most during upgrades: an agent that used `claude-opus-5-6` as its advisor needs a new advisor `model` when the agent moves to Claude Fable 5.2 or Claude Mythos 5.2.